Three engineers at a travel company each wrote a job that reads Claude Plugin data. Aisha's job polls the list of Plugin collections, and she sized it assuming the whole request allowance was hers because she calls a different URL than her colleagues do.

That assumption is wrong for the Plugins API. All of its `GET` requests and validation requests share a single rate limit of 300 requests per minute, and List Plugin Marketplaces (`GET /v1/organizations/plugin_marketplaces`) counts toward it. The limit applies to the organization the key was created in, or to the parent organization if the key has no organization of its own. The three jobs must stay within 300 per minute combined when their keys come from the same organization.

Aisha can cut her request count by raising `limit`, which allows up to 1000 items per page. The Plugins API serves Claude Enterprise organizations only, except those with HIPAA readiness enabled.